How far can token throughput grow on `bedrock-mantle` without additional Anthropic approval? The ceiling is 500,000 output tokens per minute (TPM) and 5 million input TPM. A request for 4 million input TPM, for example, falls inside that range. The starting point for any such request is 2 million input TPM, which is the default quota for Claude in Amazon Bedrock.